Old parish registers are full of gaps, so a genealogy site's developer let all 18 fields of a baptism record be either text or empty, written like this:

```json
"godparent": { "type": ["string", "null"] }
```

The site transcribes records with structured outputs on Claude Opus 5. A type array such as this one makes the field a union-typed parameter, and so does `anyOf`. Claude 5.5 and earlier models allow 16 of these in total across all strict schemas in a request, and every property that allows `null` takes one of the 16. Unions are especially expensive because they create exponential compilation cost when the API turns the schema into a grammar.

With 18 nullable fields the schema is two over. Fields that every register fills in, such as the child's name and the year, can go back to a single type.